Claude Fable 5.2 has two platform gaps for compaction and preserved thinking, and Claude Fable 5.1 has one. The beta lets thinking blocks in kept turns stay valid once the API has replaced older messages with its own summary. Neither Fable version is listed on Microsoft Foundry (hosted on Azure). Fable 5.2 is additionally absent from Amazon Bedrock, where Fable 5.1 is supported. Both versions appear on the Claude API, Claude Models on Google Cloud (Google managed), Microsoft Foundry (hosted on Anthropic) and Claude Platform on AWS.